A junior data engineer has used up her training budget for the year. She wants to take part in Anthropic's developer day, and before she raises it with her manager she needs to know what a ticket costs, and whether watching online is cheaper than being in the room.

There is no price to compare, because Code with Claude is free in both forms. Anthropic, which hosts this series of developer events, states that "both in-person attendance and the livestream access are free." The two routes differ in how a person gets in. An in-person seat at Code with Claude required an application, since space is limited, while the livestream required registration. She can tell her manager that neither kind of admission draws on the training budget.